**Glossary: names that come up when speeding up a Claude application**

These terms belong to the claude-api skill, a set of workflows that a coding agent follows when working on Claude API projects.

**`latency-optimize`.** The workflow invoked as `/claude-api latency-optimize`. Its target is time per completed task, meaning the wait that an application's users feel.

**`cost-optimize`.** The sibling workflow, used when the goal is to spend less and not to wait less. Its guide lives at `shared/cost-optimization.md`.

**Lever.** A kind of change that might shorten the wait, such as caching or streaming. Each lever has its own heading in `shared/latency-optimization/levers.md`, which explains what the lever is, the situations it suits, the risks it carries and the docs page to fetch for it. The agent reads the heading when that lever comes up, not in advance. Facts that can change, such as availability, limits and prices, come from the fetched page.

**Eval.** The project's quality test. A change counts as a win only when the eval shows that quality held and a measurement shows that the wait fell on this workload.

**Search.** The case where many changes are weighed against each other on an eval. The reference for it is `shared/latency-optimization/search.md`. A user who asks about one lever doesn't need it.

**Handover target.** Another workflow to which `latency-optimize` can pass the work. Apart from `cost-optimize`, there are four of them: `build-eval`, `prompt-audit`, `hillclimb` and `preserved-thinking-migration`. A user's yes to a sibling guide only starts it; its sign-offs and billed runs still need their own yes.